**My Claude agent misbehaves now and then, and I want its traces in a monitoring tool. Would Raindrop, Sentry, or Splunk work?**

Any of the three would, because Raindrop, Sentry, and Splunk are Anthropic partner platforms that can receive Claude OpenTelemetry traces. Raindrop covers agent monitoring and simulations. Sentry is for debugging broken code and misbehaving agents. Splunk lets you observe, evaluate, and secure agents.

The Claude API and the Anthropic SDK generate these traces with OpenTelemetry, a vendor-neutral standard that records a request as spans, or individual steps. For an agent, the setup affects which tool spans you get. API tracing covers server tools and MCP connector tools that the API runs, and SDK tracing covers client tools run by the tool runner. Setting up both sends both kinds to your chosen platform.